`ANTHROPIC_API_KEY` is the environment variable from which the Python SDK sample for project tag reports reads its Analytics API key, so the client is built with no arguments:

```python
client = anthropic.Anthropic()
```

The key must have the `read:analytics` scope. The primary owner turns on the Analytics API and creates it. A key that belongs to a parent organization can't report by project tag, a label on a claude.ai project. These Usage and Cost Analytics API reports are in beta and are only for Claude Enterprise organizations.